A museum's digital team packs its plugin folder with a desktop archiver, adds a "notes" form field to the upload, and wonders why the Claude Enterprise pre-import check rejects the request with `400`.

The Plugins API endpoint `validate_archive` accepts `multipart/form-data` with exactly one part. That part is `archive`, sent as a file part with a file name, and no other form field is allowed. The file has its own requirements:

- It is a `.zip` of the marketplace directory, 32 MB at most.
- Compression is DEFLATE or STORE only.
- Contents sit at the root or inside one folder, as a Git host's download produces.

With the Python SDK, open the file in binary mode:

```python
import anthropic

client = anthropic.Anthropic()

with open("marketplace.zip", "rb") as archive:
    report = client.organization.plugin_marketplaces.validate_archive(archive=archive)

print(report.total_plugin_count)
```

The call needs an Enterprise Admin API key with `read:plugins` or `write:plugins`.